**Return type of `GET /v1/vaults/{vault_id}`?**

*Modeling responses for a Claude API client. What does the beta vault retrieval call give back: a list, a wrapper, something else?*

One object of type `BetaManagedAgentsVault`. That is the Claude Managed Agents representation of a vault, the store of credentials that agents draw on during sessions. In the Claude API's example 200 response for Retrieve a Vault, the vault's fields sit at the top level of the JSON body:

```json
{
  "id": "vlt_011CZkZDLs7fYzm1hXNPeRjv",
  "archived_at": null,
  "created_at": "2026-03-15T10:00:00Z",
  "display_name": "Example vault",
  "metadata": {
    "environment": "production"
  },
  "type": "vault",
  "updated_at": "2026-03-15T10:00:00Z"
}
```

The endpoint is in beta.